Session creation is the single window in which Claude Managed Agents (beta) lets persistent memory be connected to a session. An application that launches a session first and looks up the right memory store (the workspace-scoped container that survives across sessions) later has the steps in the wrong order. The store ID has to be known up front, and it cannot refer to an archived store. It goes into the create request's `resources[]` list as an object of type `memory_store`:

```json
{
  "resources": [
    {"type": "memory_store", "memory_store_id": "..."}
  ]
}
```